**Why Claude Tag starts asking a Slack member to connect an account**

A member who has been messaging Claude one-to-one in Slack may find that it now asks for a connected Claude account. One of three thresholds was hit: 50 sessions; $50 of usage, or the default limit for channels when that amount is lower; or 7 days counted from the first such DM or from starting the daily briefs on offer. Whichever arrives first ends the period. This is Claude Tag's limited-time DM access for members without a Claude account, paid from the organization's balance and unavailable to Slack guests.